**Unexpected plugins and skills on Vertex**

Beatriz uses Claude Code through Vertex on a laptop that also had Claude Desktop. She saw plugins and skills in Claude Code that she hadn't added there. She uninstalled Claude Desktop, and they were still present.

Claude Code 2.1.359 (January 5, 2027) changed Claude Code on Bedrock, Vertex, Foundry and gateways to also load the plugins and skills that Claude Desktop offers on the same computer. This begins once Claude Desktop has 2.1.359 too, and the plugins and skills stay after Claude Desktop is uninstalled.

Uninstalling is therefore not the off switch. To turn the loading off, Beatriz sets both of these settings to `false`:

```json
{
  "syncClaudeAiPlugins": false,
  "syncClaudeAiSkills": false
}
```